**The provider's node cannot reach SPIRE Server**

An operator setting up Claude API federation wants to run the SPIRE OIDC Discovery Provider, which serves the signing keys Anthropic fetches, on a node with no route to SPIRE Server. The option `server_api { address = "unix:///run/spire/sockets/private/api.sock" }` does not fit, since it relies on the Server's privileged API socket. The provider can get the bundle from a SPIRE Agent's Workload API instead, which is also the choice when Server API access should be withheld. Supply `socket_path` and `trust_domain` in a `workload_api` block.